Summing per-user Claude Tag numbers is not a way to reproduce the Claude Tag counts from `/summaries`. Slack users who have not linked a Claude account show up in the `/summaries` figures alone, while the per-user data covers only linked users. That per-user Slack activity is returned by the Claude Enterprise List User Activity endpoint (`read:analytics` scope) in `claude_tag_metrics`, an object that is absent on deployments without Claude Tag reporting.